**Q:** Inside srt on Linux I tried to `mv` a folder containing a nested repo and got "Device or resource busy". Why?

**A:** The folder is pinned. On Linux, Anthropic Sandbox Runtime (srt) makes every existing ancestor of a protected path a mountpoint, up to the allowed write root covering it. Protected paths are write-denied paths, read-denied files or directories, and masked credential files. Inside the sandbox, `mv` or `rmdir` of a pinned directory fails with `EBUSY`, and `rm -rf` of a nested repository leaves the pinned directories and protected files such as `.git/hooks` behind. Because a pin is buried under the mounts above it, reads, writes, creation, renames and hard links inside or across a pinned directory are unaffected.